**Q: After years on Etsy I have more reviews than I can reread. How do I get the recurring complaints out of them with Review Replies for Etsy?**

Use `review-patterns`, the summarizing skill in the Review Replies for Etsy plugin from the Claude marketplace. The listing says it summarizes Etsy reviews along three lines: what buyers praise, what they complain about, and what to fix in the listing or packing. The summary thus includes suggested fixes as well as the praise and complaints themselves. The skill is designed for moments when a seller asks what customers say, wants review insights or wants to know the common complaints, so your question matches it directly.